Blanket retry rules for server errors are a pitfall with the Compliance API. Certain 500 responses are deterministic, so a library configured to resend on any 5xx gets the identical failure on the second attempt, the third, and all the rest. Integrations built on the Anthropic SDK avoid this without extra work, because the SDK reads the signal itself. Those using a generic HTTP retry library have to turn retries off for these responses, which the API marks with the header `x-should-retry: false`.